A product counsel at a media company already keeps a spreadsheet of which AI tools staff may and may not use, and she does not want to repeat it all aloud during setup. The cold-start interview in the ai-governance-legal plugin (Anthropic's claude-for-legal repository) checks for this first. Part 3, "Use case registry and red lines" (4-5 min), opens by asking whether the user has an existing AI use case registry, an AI policy, or a list of approved/prohibited AI tools that Claude can read.

She can paste the contents, share a file path, or say "no." If she shares a document, the skill extracts its positions and skips the scenarios it already covers. If she says no, the interview walks her through hypothetical AI use scenarios instead to learn where her company draws its lines.